**Q: Claude always asks me before it changes a record in our connected ledger, so I assume my new scheduled task will ask too. Right?**

Don't assume that. Whether Claude requests approval before an action in a connected tool, such as changing a record, depends on your permission setting. Scheduled tasks are separate: they have their own approval mode, and a newly created one may be set to act without asking you. The approval prompts you see in chat don't tell you how the scheduled task is configured. After you create a scheduled task in Claude, open it and check which mode it is in.